**If I never touch the effort setting, what does Claude Sonnet 5 use? I assumed it would land somewhere in the middle.**

It doesn't start in the middle. On Claude Sonnet 5 the `effort` parameter defaults to `high`, and that default applies both on the Claude API and in Claude Code. The parameter steers the depth of adaptive thinking, the mode in which the model decides how much to think. You may be recalling Claude Sonnet 5.6, whose default on the Claude API is `medium`. With Claude Sonnet 5, pick an `effort` level for each workload instead of letting every job inherit `high` without a decision.